# `/help` and `/feedback` in Claude Code

`/help` is the built-in Claude Code command that lists what's available in your session. `/feedback` files an issue from the terminal and is an alias for `/bug`. Sending a report with `/feedback` transmits that conversation, including any code in it, to Anthropic, which may use the feedback to improve its products and services.

```
/help
/feedback
```